**Do I have to add container hardening myself to the manual MCP tunnel compose file, or does the reference one include any?**

Several controls are already there. In the manual-flow Docker Compose file for MCP tunnels on Claude Platform (research preview), the `cloudflared` and `mcp-proxy` images are pinned by SHA-256 digest, and both services have these settings:

```yaml
restart: unless-stopped
user: "65532:65532"
read_only: true
security_opt:
  - no-new-privileges:true
cap_drop:
  - ALL
stop_grace_period: 30s
logging:
  options:
    max-size: "10m"
    max-file: "3"
```

Each container runs as non-root on a read-only filesystem, with privilege escalation disabled and all Linux capabilities dropped. The remaining lines cover restarts, a 30-second stop grace period and log rotation. You remain responsible for adapting this reference to your organization's security requirements.